A person tired of re-explaining a recurring process can ask Claude for help packaging it. In a new conversation, with Cowork selected when the option is shown, the opening message can be along the lines of "I want to build a skill for [the recurring process]. Walk me through what you need to know." Working with Claude like this is the quickest route to a Claude Cowork skill, the folder of files and resources that Claude follows whenever a matching task comes up.